# Lab: parsing a packing slip with `client.messages.parse()` in Python

**Goal.** Use structured outputs on Claude Platform, which make Claude's response follow a JSON schema sent with the request, to read a packing slip. The slip holds values that occur once (slip number, recipient) and rows that repeat (the boxes shipped). One request covers both kinds, just as an invoice extraction can return its number, date, customer name and total next to `line_items: list[LineItem]`.

**Part A: declare the repeating record first.** A small Pydantic model describes one row, and the outer model holds a list of them.

**Part B: send the class and the text separately.** The outer class goes to `output_format`, uninstantiated. The raw slip goes into a user message.

**Part C: read the result** from `response.parsed_output`.

```python
import anthropic
from pydantic import BaseModel


class Box(BaseModel):
    contents: str
    quantity: float


class PackingSlip(BaseModel):
    slip_number: str
    recipient: str
    boxes: list[Box]


client = anthropic.Anthropic()
slip_text = """
Slip PS-881
Ship to: Harbor Cafe
4 boxes of paper cups
1 box of lids
"""

response = client.messages.parse(
    model="claude-sonnet-5-6",
    max_tokens=4096,
    output_format=PackingSlip,
    messages=[
        {"role": "user", "content": f"Extract packing slip data from: {slip_text}"}
    ],
)

print(response.parsed_output)
```

**Extension.** Repeat the run with another value for `model`. In the Claude 5.x Opus, Sonnet and Haiku lines, the choices that support structured outputs are:

- Sonnet: `claude-sonnet-5-6`, `claude-sonnet-5-5`, `claude-sonnet-5`
- Opus: `claude-opus-5-6`, `claude-opus-5-5`, `claude-opus-5`
- Haiku: `claude-haiku-5-5`